`discovery` and `inline` are two modes for registering a SPIFFE issuer with Anthropic's Workload Identity Federation for the Claude API. With `discovery`, Anthropic reads an OIDC discovery document from an HTTPS URL that must be publicly reachable. With `inline`, you export the JSON Web Key Set (JWKS) for the SPIFFE trust domain and register it directly. SPIFFE is the CNCF standard for workload identity, and the JWKS holds the keys used to validate its JWT-SVIDs (signed JSON Web Tokens).